Editors using a video-production agent watch it idle between Claude API calls. It looks up clip metadata, asks for the same license record twice, sometimes waits on an unresponsive storage service, and runs an export that takes minutes.

When the time goes to slow tools, running independent read-only calls concurrently is one lever, and there are more. The application can start those calls as each one finishes streaming, cache repeats such as the license record, and add timeouts for the storage service. A custom tool that takes minutes, like the export, is the case for async tools, and their output must be handled safely.

Tools with side effects or an order need care: publishing a video has to follow the export. Near-instant tools, such as a timecode converter, are a case to skip, since they hold little of the wait.